Claude's Model Context Protocol (MCP) support grew in 2026, when Anthropic shipped support for new protocol extensions along with features meant to make MCP easier to build on and deploy. In its July 28, 2026 announcement, Anthropic named four items: MCP Apps, enterprise-managed auth, observability for developers building connectors, and MCP tunnels, the last of which was in research preview.